Migrating one workload at a time is possible for organizations moving off static credentials on the Claude Platform, since existing API keys keep working next to the newer method. To begin, a team can read the setup guide for its identity provider or connect its first workload in the Claude Console. The newer method is Workload Identity Federation (WIF), generally available as of June 17, 2026.